# Timeline: long-running work in Claude Code 2.1.0 to 2.1.5

The early 2.1 releases of Claude Code, Anthropic's terminal coding tool, changed how slow commands, background work and bulky results were handled.

**2.1.0: one shortcut for backgrounding.** Ctrl+B was unified across bash commands and agents. Pressing it now sent every running foreground task to the background simultaneously.

**2.1.2: large output kept whole.** Large bash command outputs had been truncated. This release saved them to disk instead, which allowed Claude to read the full content. Large tool outputs received the same treatment, persisted to disk and reachable through file references.

**2.1.3: more time for hooks.** Tool hooks had been limited to 60 seconds of execution, and the timeout became 10 minutes. The release also added detection of unreachable permission rules. Warnings appeared in `/doctor` and after saving rules, naming where each rule came from and giving actionable fix guidance.

**2.1.4: an off switch.** The `CLAUDE_CODE_DISABLE_BACKGROUND_TASKS` environment variable arrived to disable background task functionality entirely. Its scope covers both auto-backgrounding and the Ctrl+B shortcut that 2.1.0 had unified.

**2.1.5: a movable temp directory.** A second environment variable, `CLAUDE_CODE_TMPDIR`, let users override the directory in which Claude Code places its internal temp files. It was described as useful for environments with custom temp directory requirements.